**Q: My understanding is that `lesson.json` in the `k12-lesson-plan-creation` skill only feeds the Word output. Correct?**

No. In this skill from Anthropic's anthropics/k12-teacher-skills repository, the Word path does render `lesson.json` block by block, but the file is written on every path. When the output isn't Word, the Claude Docs and Design pages are made from it. The difference lies in who handles presentation. On the canvas, the skill tells Claude to render each block in whatever way serves the page, and to take over the jobs the Word renderer performs by itself. Sizing answer boxes and drawing ruled lines are two such jobs.